**"Google's credential-minting endpoints are refused" (Claude Tag)**

The HTTP 403 reason "request blocked: this credential has restrict_credential_minting set, so Google's credential-minting endpoints are refused" comes from a Google Cloud identity that was connected to Claude Tag with **Block requests that mint new credentials** selected. Claude sent a request that the block refuses, such as one that creates keys, tokens, or other credentials. If Claude doesn't need that request, nothing has to change.